Rafael looks after the laptops for a small development team. The developers are about to build MCP servers in Python and want to try out their tools in a browser. Since the servers are Python, he planned to install only Python and leave an old Node.js release in place.

That plan misses a requirement. The browser-based tester is the MCP Inspector, included in the Python MCP SDK and started like this:

```bash
mcp dev mcp_server.py
```

The `mcp dev` command now starts version 2 of the MCP Inspector, and version 2 requires Node.js 22.19 or later. Rafael should put at least that Node.js release on each machine, even though the server code itself is Python. Developers then activate their Python environment, run the command and open the local URL it provides.